Ravi is debugging an internal MCP server and wants to see exactly which arguments Claude Code sent to it. He turns on tool details and finds that a long SQL string in one call is cut off.

With `OTEL_LOG_TOOL_DETAILS=1`, Claude Code's OpenTelemetry `claude_code.tool_result` event carries `tool_input`, the tool's arguments serialized as JSON, and MCP tools are included. The attribute is size-limited: values longer than 512 characters, deeply nested structures and large collections are truncated, and the whole payload is bounded to about 4 K characters. Ravi can use it to check argument names and short values, but not to reconstruct large inputs.

On v2.1.332 or later, the `message` argument of `SendUserMessage` and Cowork's `mcp__cowork__send_user_message` appears as `<N chars; not recorded>` unless response text is included, for example with `OTEL_LOG_ASSISTANT_RESPONSES=1`.